Priya is building a desktop writing assistant, and her team's Model Context Protocol (MCP) server already offers several ready-made prompts. So far she has copied their wording into her app by hand, and her copies drift out of date whenever the server team edits them.

Her app can ask the server for the prompt instead. In MCP specification version 2026-07-28, a client gets a prompt provided by the server by sending the `prompts/get` method, typed as `GetPromptRequest`. It is a JSON-RPC request, meaning a message that expects a response, and it has four parts, none of them optional:

```ts
interface GetPromptRequest {
  jsonrpc: "2.0";
  id: RequestId;
  method: "prompts/get";
  params: GetPromptRequestParams;
}
```

Priya sets `jsonrpc` to `"2.0"`, gives the request an `id`, sets `method` to `"prompts/get"`, and always includes `params`, the object in which she names the prompt she wants.